**Q: We've switched to the new projects beta in Claude. Claude Science runs fine in my own project but not in the one I share with my labmates. Did I misconfigure something?**

What you're seeing matches a current limit. In the new version of projects, which is in beta, Claude Science works in projects that are private to you. It doesn't yet work in shared projects.

So keep the Claude Science work in a private project for now. To collaborate, Claude Science (also in beta) lets you share an analysis or write up results together with your team.